**Why the MCP Inspector may show no tab for events**

On a legacy-era connection the MCP Inspector web client never sends `events/*`, so it hides the screen for inspecting events. The screen is also missing on a modern-era connection when the MCP server has not declared the `io.modelcontextprotocol/events` extension. Connect in the modern protocol era to a server that does declare the Events extension, and the Events tab joins the tab bar.